# How to set the time range on the Claude Enterprise per-user cost report

These steps apply to `GET /v1/organizations/analytics/user_cost_report`, the legacy per-user cost endpoint for Claude Enterprise organizations, which needs an API key with the `read:analytics` scope.

**1. Pick the start.** `starting_at` is required and inclusive. Write it as an RFC 3339 timestamp that carries a time zone. It cannot be earlier than `2026-01-01T00:00:00Z`, and on the first page of results its UTC day must be no more than 456 days before the current UTC day.

**2. Pick the end.** `ending_at` is exclusive, and the range may cover at most 31 days. If you leave it out, it becomes the earlier of now and `starting_at` + 31 days. A timestamp in the last second of a minute, such as 23:59:59, counts as the start of the next minute, and this holds for both ends of the range.

**3. Decide whether you want time buckets.** A bucket is a slice of the range. With `bucket_width` set to `1d`, `1h` or `1m`, a user gets one row for each bucket in which they had usage, and every row has `starting_at` and `ending_at` filled in. Three rules come with buckets:

- `ending_at` becomes required.
- With `1m`, the range is limited to 24 hours.
- The time bucket counts toward `limit`, the page size, so one page can hold several rows for the same user.

**4. Account for rounding if you skip buckets.** Without `bucket_width`, each row aggregates the requested range, with both ends rounded down to the hour. A request from 09:20 to 17:45 covers 09:00 to 17:00.

An hourly request for a single day looks like this:

```
GET /v1/organizations/analytics/user_cost_report?starting_at=2026-06-10T00:00:00Z&ending_at=2026-06-11T00:00:00Z&bucket_width=1h
```